Every outbound call in a library-catalog chatbot goes through a shared wrapper that waits and tries again on server errors. Is that wrapper safe around the call that stops billing a customer?

Only partly. The call is the Claude API's unlink endpoint, `POST /v1/user_profiles/{id}/unlink`, used for Linked billing in Claude Platform OAuth (beta; behavior can change). After a `503`, repeating it with backoff works, with two limits. The repeat has to come within a day of the first request. It also ends any connection that the customer made in the meantime, so a library that linked again would be disconnected.

The alternative avoids both limits: send a revocation request to `auth.claude.com` for each `connection_id` that you had stored before the failed request. That works at any time and doesn't touch a newer connection.